**Q: I've never contributed to an Anthropic project and I'm about to send a patch to their TypeScript SDK. What license will my code end up under?**

Your contribution will be licensed under the Apache License, Version 2.0. The CONTRIBUTING.md of anthropics/anthropic-sdk-typescript, the GitHub repository of the Anthropic SDK for TypeScript, puts it this way: "By contributing to this repository, you agree that your contributions are licensed under the Apache License, Version 2.0." The agreement is tied to the act of contributing. The guide points to the repository's `LICENSE` file for the license itself.